Last week a finance controller pulled a list of unknown counterparties out of TRES Finance, and his team has since written in who each one is. He now wants those names back in the system.

That return trip is the job of `tres-import-contacts`, a skill in the TRES Finance plugin for Claude Code. It forms the second half of the contacts workflow. In the first half, the user exports unidentified addresses with the `export-3rd-party-contacts` skill and fills in names and tags. Saying "I filled in the contacts file, now import it" triggers the second half. The file need not come from the export, since any CSV or XLSX that maps addresses to names is accepted. The import skill is not meant to trigger for exporting or extracting unidentified addresses, or for viewing or searching the existing address book.